Restarting from the first prompt is how a conference agenda planner currently recovers when a `claude-sonnet-5-5` response ends on `stop_sequence` just after a tool call. The developer is unsure whether the odd final block is safe to send back.

That block is a stand-in progress update. Progress updates (beta) are `thinking` blocks holding Claude's notes between tool calls, and a response that stops on `max_tokens`, `model_context_window_exceeded` or `stop_sequence` shortly after a tool call or result can end with one in place of the unfinished work.

The conversation can continue from there in two steps:

1. Send the assistant message back unchanged, with the stand-in block still in it.
2. Add a `user` message containing a `tool_result` for each `tool_use` block in that assistant message.

If Claude asked for two speaker lookups, the `user` message carries two results. With Resumable Messages turned on, the stand-in block does not occur.